**Q: Which schema edits to the Anthropic Terraform provider count as invalidating someone's existing configuration?**

Under the heading "the configuration is no longer valid", the provider's REVIEW.md counts these as breaking changes, among others:

- A resource type, data source, argument or attribute removed or renamed rather than deprecated.
- Something optional made required, or a required one added.
- A changed type or shape: string to number, list to set, one object to a list, or an attribute turned into a block.
- A value newly required to be known at plan time.
- A referenced computed or data source attribute removed, retyped or made unreadable.

The attribute-to-block case is the move from the first form below to the second:

```
x = {}
```

```
x {}
```